**OAuth on Claude Platform on AWS? And what about signing in with Claude?**

Neither is currently available on Claude Platform on AWS, the Anthropic-operated offering that you access through an AWS account. OAuth authentication isn't supported, so authenticate requests with SigV4 (AWS request signing) or with an API key.

Signing in with Claude, which is in beta, is also on the list of unsupported capabilities. If your app needs to support it, create that app in an organization on the first-party Claude API. An organization on Claude Platform on AWS isn't the place to create it.